A missing-parameter error result is a Claude API `tool_result` block that names the required parameter Claude left out of a tool call and sets `is_error` to `true`. Once Claude receives it, Claude can call the tool again with the missing information filled in. This `user` message reports an absent `location`:

```json
{
  "role": "user",
  "content": [
    {
      "type": "tool_result",
      "tool_use_id": "toolu_01A09q90qw90lq917835lq9",
      "content": "Error: Missing required 'location' parameter",
      "is_error": true
    }
  ]
}
```